A new file can appear in a user's Google Drive, or a file that Claude made earlier can be shared, moved, or trashed, without Claude having asked for approval. This can happen with the Google Drive connector under some settings, and the Auto permission mode is one of them. The time to look at the approval settings is before the work begins, if the user wants a say on every change. Selecting Manual as the permission mode, where the message box has that setting, is one of those checks.